**Do I still have to prompt Claude to quote the PDF back to me so I can check its answers?**

No. The Claude API has a citations feature, supported on all current Claude models, that returns structured references alongside the answer. Place a document block in the user message, set `"citations": {"enabled": True}` on it, and follow it with a text block holding the question. In this Python example, `pdf_data` is the base64-encoded PDF string and `client` is an `anthropic.Anthropic` client:

```python
MODEL = "claude-sonnet-5-5"

response = client.messages.create(
    model=MODEL,
    max_tokens=2048,
    messages=[
        {
            "role": "user",
            "content": [
                {
                    "type": "document",
                    "source": {"type": "base64", "media_type": "application/pdf", "data": pdf_data},
                    "title": "Amazon 2023 Shareholder Letter",
                    "citations": {"enabled": True},
                },
                {
                    "type": "text",
                    "text": "What was Amazon's total revenue in 2023 and how much did it grow year-over-year?",
                },
            ],
        }
    ],
)
```

Prompt-based techniques often make Claude output full quotes, which raises output tokens and cost.